**Migma: email marketing run from Claude**

Migma is a plugin on the Claude marketplace, listed at claude.com/marketplace/plugins/migma. It lets a person run email marketing from inside Claude: Migma designs campaigns that match the brand and sends them once the user approves. The listing also claims that Migma gets better with every send.

*Brand DNA.* Work begins with the brand. Migma reads the company's website and assembles what it calls Brand DNA, which consists of the logo, the colors, the fonts and the tone of voice. On top of that, users can save facts that stay true over time, such as their products, offers and policies. Each new email then begins from this stored knowledge.

*What it produces.* Migma creates three kinds of email work: campaigns, welcome series and transactional emails. A preview of each email appears directly in the Claude conversation. There are two ways to revise a draft. The user can describe the change in plain language, or can open the email in Migma's visual editor and adjust it by hand.

*Design principles.* According to the marketplace listing, every Migma email rests on six principles that the listing describes as research-backed:

1. personalization
2. tone
3. visuals
4. emotion
5. values
6. clarity